A Google Cloud project has both an ID, such as `acme-claude-storage`, and a number, such as `123456789012`, and only the number works when you register a bucket for Enterprise Frontier Safeguards (beta) customer-owned storage through the Admin API. Anthropic turns away the ID. Send the number as a quoted string in `provider_config.project_number`, and mark the provider as Google Cloud by giving `provider_config.type` the value `gcp`. In the Python SDK the dictionary looks like this:

```python
provider_config={
    "type": "gcp",
    "project_number": "123456789012",
    "bucket_name": "acme-claude-retention",
    "region": "us-east5",
}
```